The HTTP status is not always what settles a retry in the Anthropic Go SDK. For `client.Messages.New()` and most other methods, statuses 408, 409, 429 and 5xx are retried by default, yet a response can carry its own `true` or `false` instruction, and the SDK follows it in place of the status. A 409 marked `false`, for instance, is not retried. The instruction is the `x-should-retry` header. Certain create methods have narrower rules, and a `true` there does not trigger a retry for errors outside those rules.